**I handle IAM for our Claude Platform on AWS account, and a colleague wants to enable the Compliance API. Where do they do that, and what do I have to grant?**

Your colleague uses the **Compliance API** toggle on the Compliance page of the Claude Console, at platform.claude.com/data-controls/compliance. Their IAM principal needs this action and resource:

```
aws-external-anthropic:UpdateComplianceSettings
Resource: "*"
```

The `AnthropicFullAccess` policy already includes that action, so a principal with that policy has it. Reading the Activity Feed afterward, for example to see the `anthropic_access` events that Access Transparency records when Anthropic personnel view your data, needs a different action: `aws-external-anthropic:ListComplianceActivities`.